Ingrid maintains the login service for a veterinary scheduling company. Years ago she skipped the step where a client proves that it started the sign-in it is finishing. Now her team is building a remote MCP server so clinics can check appointments from Claude, and she wonders whether choosing a different way of registering Claude as a client would let her keep skipping it.

It wouldn't. Claude includes a PKCE (RFC 7636) `code_challenge` with `code_challenge_method=S256` on every OAuth authorization request, whichever registration mechanism it uses, such as Dynamic Client Registration or a Client ID Metadata Document. Her authorization server, the service where users sign in, must therefore support S256 PKCE. The same authentication infrastructure backs claude.ai, Claude Desktop, Claude mobile, Claude Code and Cowork, so the requirement applies on all of them, and Ingrid has to add S256 support before the connector ships.